**Unfamiliar server-sent event names in PHP**

Code that consumes server-sent events through Anthropic's PHP SDK client can be handed events with names that the client does not recognize, because it yields them. This behavior began on 2026-10-20 with version 0.60.0 of `anthropics/anthropic-sdk-php`. Google Cloud users were affected by that release too: it added the organization endpoint and moved the integration onto the v1 endpoints.